The `usage` object shows up in both `message_start` and `message_delta` when a Claude Messages API stream uses web search, and the two copies can disagree. In Anthropic's example with Claude Opus 5.6, the first listed `input_tokens` 2679 and `output_tokens` 3, while the second listed 10682 and 510. Each copy also included `cache_creation_input_tokens` and `cache_read_input_tokens`, and both fields were 0 in both events of that example.